**Hooks in Claude Code: first release and 1.0.41 changes**

Hooks, commands that Claude Code triggers on events and passes an input to, were released in Claude Code 1.0.38 on June 30, 2025. Version 1.0.41, dated July 3, 2025, refined them in three ways. It split Stop hook triggering into two events, `Stop` and `SubagentStop`. It enabled an optional timeout that can be configured for each hook command. It also added a `hook_event_name` field to the hook input.